**Q: I assumed my MCP-app widget should paint its own solid background so it looks like a finished card. Is that the recommended styling?**

No. The host already renders the widget's iframe inside its own card chrome, so the `build-mcp-app` skill in Anthropic's `mcp-server-dev` plugin says to paint a transparent background and adopt the host's CSS tokens (custom properties such as `--color-text-primary`, `--color-text-secondary` and `--color-border-default`). That lets the widget blend in across light and dark themes and across different hosts. The pattern also declares a color-scheme meta tag:

```html
<meta name="color-scheme" content="light dark" />
```

```css
:root {
  --ink:  var(--color-text-primary,   #0f1111);
  --sub:  var(--color-text-secondary, #5a6270);
  --line: var(--color-border-default, #e3e6ea);
}
html, body { background: transparent; color: var(--ink); }
```